Sam asked for Claude API tokens that last an hour, yet his evaluation job loses access after about ten minutes.

The setting involved is `token_lifetime_seconds` on a Claude API federation rule, the rule that mints access tokens for an external OIDC identity. It accepts 60 to 86400 seconds and defaults to 3600 (1 hour). Minted tokens are also capped by how long the presented identity token, the assertion, remains valid:

```
max(60, min(this value, 2 × remaining assertion validity))
```

Sam's assertion had 300 seconds left at exchange, so the cap was `max(60, min(3600, 600))`, or 600 seconds. Raising the field to 86400 would give the same result. An assertion with 20 seconds left yields 60 seconds, the floor. For the full hour, Sam has to exchange an assertion with at least 1800 seconds of validity remaining.